**Two `user` messages meet at the summary boundary**

Cutting a `claude-sonnet-5-6` history at an arbitrary index can leave a `user` message as the final summarized item and another `user` message as the first retained one. The Claude API merges the second into the first, and it does the same when the first retained item is a mid-conversation `role: "system"` entry. Retained thinking depends on avoiding that merge. One way is to let Claude's reply open the retained part, which happens when the compaction request (beta, `compact-2026-09-04`) uses exactly the `messages` of a request sent earlier.